**New here. Has Anthropic published anything on making Claude API calls finish faster, or do I have to work it out myself?**

There is a published resource. Anthropic has a cookbook titled "Latency optimization on the Claude API", available at:

https://platform.claude.com/cookbook/latency-optimization-latency-optimization

Latency here means the wait for a completed task. Whatever you decide to try after reading, verify it on your own workload. Time the current setup alongside the changed one in the same run, since latency varies with traffic load and time of day. Also run your project's eval, the tests that score answer quality, because a timing shows only that the wait changed and says nothing about whether the answers held up.